Tomás leads an operations team that is starting to let AI agents sort incoming employee requests. Reading the queue is only half the work. He wants the agents to close the easy requests, pass the hard ones up, and leave notes, and he wants to limit what they may do and see afterwards what they did.

The Risotto plugin for Claude addresses this, according to its listing in the Claude marketplace. The listing says users can resolve, escalate, and comment on requests without leaving their client, which makes Risotto "a native part of how your agents triage and act on requests." On Tomás's two questions about control, the listing states that the plugin comes "with scoped permissions and full audit logging built in." The three actions have matching tools in the plugin: `resolve_ticket`, `escalate_ticket` and `add_comment`.